**What a Claude data export contains**

A Claude data export is a downloadable copy of a person's conversation data and account user data. Individual users on the Free, Pro, Max, and Ultra plans can request one.

Four kinds of material go into the export: conversation data, the user data for the account, any voice recordings the person has shared with Anthropic, and saved monthly recaps, although the recaps come with some exceptions. The original files a person uploaded to Claude are left out. The saved Personal Finance dashboard is not yet part of the export either.

Artifacts are handled differently from chats. The export holds a list of artifacts with a link to each one, and entries can also carry details such as title, description, type, dates, view counts, and the number of people each artifact is shared with. An artifact's text, files, comments, and earlier versions stay out of the export, as do files uploaded to the artifact. Because this link-based format is still rolling out, someone it hasn't reached yet may find that their export still includes artifacts' contents.

Two groups of artifacts never appear on the list. Deleted artifacts are omitted, and so are legacy artifacts, meaning those made in a chat before September 16, 2026. For a legacy artifact, the text is usually in the chat where it was made.

| Item | In the export? |
|---|---|
| Conversation data and account user data | Yes |
| Voice recordings shared with Anthropic | Yes |
| Saved monthly recaps | Yes, with some exceptions |
| Original uploaded files | No |
| Saved Personal Finance dashboard | Not yet |
| Artifacts | As links, once the rollout reaches you |
| Deleted or legacy artifacts | Not listed |